Managing cache breakpoints by hand stopped being necessary for Messages API conversations on February 19, 2026, on the Claude API and Microsoft Foundry. The system could instead pick the last cacheable block itself and advance that cache point as more turns were added. All it took was one `cache_control` field in the request body, and developers who wanted finer control could combine it with block-level cache control. Anthropic called the feature automatic caching.